Priya runs operations at a small wealth management office. One of her advisors has asked whether the AI tool he uses can connect to outside services, and she wants to know where those connections come from and how many there are before she answers him.

Anthropic's changelog addresses this in an entry titled "11 partner connectors for Claude for Financial Advisors." According to the entry, eleven partner connectors, meaning connectors from Anthropic's partners, are now available in two places. They are listed in the Claude connector directory, and they are also included in the Claude for Financial Advisors plugin.

Priya can therefore tell the advisor that the number is eleven, that he can find them listed in the connector directory, and that the Claude for Financial Advisors plugin already includes them.